A QA lead at a small web shop wants her coding agent to help maintain the written checklists that her testers follow by hand. She also wonders whether the same help extends to the sessions in which testers work through those checklists.

The testdino-manual-tests skill, part of the TestDino plugin in the anthropics/claude-plugins-community GitHub repository, answers the first need. It is meant for users who want to create, update, or browse manual QA test cases and suites in TestDino. Its description draws the limit in three words: "not execution runs."

Her second question has a different answer. The skill treats manual execution runs as a separate workflow, which should use TestDino's manual-run tools. Writing a case or adding a suite falls under testdino-manual-tests, while a run of those cases belongs to the manual-run tools.